A Legal Builder Hub user who wants to adjust a single profile setting, such as a watched registry or update notification preferences, does not need to repeat the full cold-start setup interview or edit YAML by hand. Anthropic's claude-for-legal repository provides a skill for this job, named `customize`. The user can optionally follow the command with the name of a profile section or with a description of the desired change.

```
/legal-builder-hub:customize
```